The Google Docs plugin in the Claude marketplace gives Claude a set of editing abilities inside a user's documents. According to the listing, Claude can produce a summary of a document, rewrite existing sections or add new ones, and fix formatting. It can also work with several document elements beyond plain text: tables, images, headers, and tabs.